**Decision guide: server-side or client-side fallback on Claude Platform**

After a refusal, an application on Claude Platform can have another model take over the request. This is called fallback, and two ways of doing it are documented. They differ in where the behavior is configured and in which rules the developer needs to read.

*Server-side fallback* is set up in the request itself, through the `fallbacks` field. A team that takes this route should read the request rules first. These cover what the field accepts, how the settings for each attempt resolve, and how server-side fallback works alongside other features. The response rules come next. They define what a response holds after a fallback, both when streaming is used and when it is not, and they say what to send back on the following turn.

*Client-side fallback* is provided as middleware in the SDKs. Its reference gives the middleware's names and options in each SDK, sets out its retry rules, and describes how it differs by language. A team with services in several languages should check the entry for every SDK that it uses.

One question applies to both routes. If the application uses fast mode, the documentation on fallback with fast mode states which speed a fallback attempt runs at and what to set for each way of falling back. Look up the setting for the route that you chose.